As a conversation with Claude gets longer, Anthropic recommends moving the prompt cache breakpoint along with it. Claude Platform can handle that placement itself by putting the breakpoint on the last cacheable block, so its position follows the growing conversation. The option a developer sets to get this behavior is called automatic caching.